**Headers on the Managed Agents List Events endpoint**

`anthropic-version`, `anthropic-beta` and `anthropic-workspace-id` are request headers accepted by List Events, the beta Claude API endpoint that returns a Managed Agents session's events at `GET /v1/sessions/{session_id}/events`. All three are optional. `anthropic-version` and `anthropic-workspace-id` are each a string, while `anthropic-beta` is an array of `AnthropicBeta` values.